**Q: My understanding is that the Claude Code Migration Kit has both a skill and a CLAUDE.md, and they're separate things. Correct?**

Yes. In the Claude Code Migration Kit, the `skill/` directory holds a Claude Code skill that walks the six migration steps. `CLAUDE.md` is a different item: the operating manual Claude Code reads when opened in the kit. They are also set up differently. The kit's `CLAUDE.md` should be copied or `@`-imported into the target repo's `CLAUDE.md` before the six steps begin. Installing the skill is optional:

```
cp -r migration-kit/skill ~/.claude/skills/code-migration
```

After copying, replace `[kit path]` inside the installed SKILL.md.